**A second check before the warehouse crew relies on it**

At a brewery, a developer built an MCP server whose tools look up keg inventory and delivery dates. It runs on the internal network, and Claude Enterprise reaches it through an MCP tunnel. He connected the connector from his own settings in claude.ai, signed in through OAuth, approved access, and saw the connector show as connected. What he hasn't seen yet is Claude pulling an actual keg count.

The connected status is the result of the sign-in check. To check the server's tools too, he tests the MCP tunnel with a tool call.

His verification therefore has two parts:

1. Connect the connector in claude.ai, on a device that can reach the OAuth authorization endpoint, and confirm that it shows as connected.
2. Test the tunnel with a tool call to the inventory server.